`organization_id` and `bucket_name` are input variables of the Terraform file that sets up an Amazon S3 bucket for Enterprise Frontier Safeguards (EFS) on Claude Platform. `organization_id` takes the Anthropic organization id, copied exactly; it is not the AWS Organizations id, and a differing value leaves Anthropic unable to use the IAM roles. `bucket_name` takes 3 to 63 lower-case letters, digits and hyphens, with a letter or digit at each end. Use the name entered in the Claude Console or, if another company registers the bucket, the name given to that company.